A crop-advisory agent for farm cooperatives fetches weather and soil readings all day, and it reasons at length about each field. The developer would like the old readings gone but wants a separate say over the earlier reasoning, and fears a single switch governs both.

There are two switches. Context editing, in beta on the Claude API, has two server-side strategies, and each can be configured independently of the other. `clear_tool_uses_20250919` performs tool result clearing. `clear_thinking_20251015` performs thinking block clearing for `thinking` blocks from earlier assistant turns.

This Python request enables only the first:

```python
response = client.beta.messages.create(
    model="claude-opus-5-6",
    max_tokens=4096,
    messages=[{"role": "user", "content": "Find this week's frost forecasts for the valley"}],
    tools=[{"type": "web_search_20250305", "name": "web_search"}],
    betas=["context-management-2025-06-27"],
    context_management={"edits": [{"type": "clear_tool_uses_20250919"}]},
)
```

With the thinking strategy absent, Claude Opus 5.6 follows its default and keeps all prior thinking.